**Q: For the async tools setting on a Managed Agents session, there's an enabled variant and a disabled variant, so my client can handle those two and throw an error on anything else. Safe?**

It isn't safe. `BetaManagedAgentsSessionAsyncTools` in the beta Sessions API on the Claude platform is an open union, and clients must tolerate unknown variants. Your code needs a fallback path that keeps going when it meets one it doesn't recognize.

The two named variants are `BetaManagedAgentsSessionAsyncToolsEnabled` and `BetaManagedAgentsSessionAsyncToolsDisabled`. The setting determines whether the agent can keep working and respond to messages while its tool calls run. A companion type, `BetaManagedAgentsSessionAsyncToolsParams`, has its own Enabled and Disabled params variants for the same setting.